During a night shift at a streaming service, a release engineer acknowledges a page about pipeline errors, watches the signal clear, and goes back to bed. An hour later the same signal trips again. In the morning review she asks whether her earlier reply still covered it.

Anthropic's On-Call Kit answers this in its `ONCALL.md` policy under "re-fire after ack". When a signal clears and then trips again, that is a new paging decision, and it gets a new entry in `paging-log.md`, the file that records paging decisions. The reason given is that "the old ack doesn't cover a new firing." This differs from the case where the condition never cleared and the thread went quiet: there Claude posts a single in-thread nudge and never re-pages the acked incident on its own.